An organization-scoped Developer API key works in several workspaces, so a Claude API request made with it fails if it names none. Two fixes exist. One is sending `anthropic-workspace-id` with the ID of the workspace to use, and the other is replacing the key with one scoped to a single workspace. The failure is recognizable as HTTP 400 with error type `invalid_request_error` and a message stating that the key is not scoped to a workspace.